Lena's client for a weather MCP server sends a normal `tools/call` for `get_weather`, receives a background job, and crashes while looking for a nested object that holds the job's details.

In the example from the MCP Tasks Extension (SEP-2663, created 2026-04-27, Final; the current specification is authoritative), nothing is nested. A `CreateTaskResult`, the reply announcing asynchronous processing, places the task fields directly in `result`:

```json
{
  "jsonrpc": "2.0",
  "id": 1,
  "result": {
    "resultType": "task",
    "taskId": "786512e2-9e0d-44bd-8f29-789f320fe840",
    "status": "working",
    "statusMessage": "The operation is now in progress.",
    "createdAt": "2025-11-25T10:30:00Z",
    "lastUpdatedAt": "2025-11-25T10:40:00Z",
    "ttlMs": 60000,
    "pollIntervalMs": 5000
  }
}
```

Lena's code should check `resultType` for `"task"` and then read `taskId`, `status` and the timing fields beside it. Here `ttlMs` is the time-to-live from creation and `pollIntervalMs` the suggested polling interval, both in milliseconds.